# Four mistaken beliefs about Claude model cost and effort

**"More tokens means a more expensive model."** Claude 4.7 and later models use about 30% more tokens for the same text, which tilts any per-token comparison against them. Cost per solved task is the fair measure. On Anthropic's SWE-bench Pro subset, moving from Claude Sonnet 4.6 to Claude Sonnet 5 at default effort gained 5 points and cost 16% less per solved task.

**"A benchmark saving will appear on my bill."** The amount saved by an upgrade depends on the work. Claude Sonnet 5.5 cost 87% less per solved task than Claude Sonnet 5 on that subset and scored about 10 points higher, yet the saving for most work is up to 30%. For Claude Opus 5 to Claude Opus 5.5, the figures are 78% on the subset and 40% on typical workloads.

**"Low effort is free speed."** Effort is the parameter that sets how much a model thinks, calls tools, and checks itself. At `low`, Claude Opus 5.5 finished its typical task sooner than at `medium`, and it lost accuracy on all three test sets:

| Test set | Time saved at `low` | Points lost |
| --- | --- | --- |
| DRACO | 84% | 13.3 |
| HLE | 30% | 3.4 |
| Internal physics problems | 47% | 14.0 |

**"At the highest levels, all the extra work goes into the task."** Claude Sonnet 5.5 at `xhigh` or `max` effort can begin review rounds of its own once the task is finished, which consumes additional time and tokens. The Prompting Claude Sonnet 5.5 guide has a prompt under the heading "Thoroughness at `xhigh` and `max` effort". Adding it to the system prompt keeps that work on the task.